**Changing a region's key or bucket for Claude on Google Cloud's Agent Platform**

Setting a different encryption key or storage bucket for one region, or switching a control on or off, takes a POST on an end customer's user profile in the Claude API beta:

```
POST /v1/user_profiles/{user_profile_id}/providers/google/data_controls
```

Anything left out, whether a control or a region, is not altered. A GET on that path shows the profile's keys and buckets for Claude on Google Cloud's Agent Platform and the status of every region. The two calls are Update Google-Managed Data Controls and Get Google-Managed Data Controls.